# Five Kinds of Automation in Claude Code Setup, Compared

When Claude runs the skill in the Claude Code Setup plugin (from the anthropics/claude-plugins-official repository on GitHub), it scans a codebase and sorts its advice into five categories. For each one it recommends only the top 1-2 automations. The plugin's README gives every category a short description and a few examples.

| Category | What it covers | Examples given |
|---|---|---|
| MCP Servers | External integrations | context7 for docs, Playwright for frontend |
| Skills | Packaged expertise | Plan agent, frontend-design |
| Hooks | Automatic actions | auto-format, auto-lint, block sensitive files |
| Subagents | Specialized reviewers | security, performance, accessibility |
| Slash Commands | Quick workflows | `/test`, `/pr-review`, `/explain` |

The descriptions mark out different roles. MCP servers integrate something external, while skills package expertise, which is why context7 and Playwright belong to the first group and the Plan agent and frontend-design to the second.

Hooks and slash commands differ in emphasis. Hooks are described as automatic, with formatting, linting and the blocking of sensitive files as the typical cases. Slash commands are described as quick workflows, and each example has a name that begins with a slash.

Review appears in two rows. Subagents are reviewers with a specialty, namely security, performance or accessibility, whereas `/pr-review` is listed among the slash commands as a quick workflow.